One team wrote its own loop on the Messages API, another built on the Claude Agent SDK, and a third only wants its agent on a different model. All three situations are covered by the migration guidance for Claude Managed Agents, the beta product that replaces hand-written agent loops with managed infrastructure. If any of these teams works on Amazon Bedrock, some of that guidance will not hold as written, and Claude Managed Agents for Amazon Bedrock is what to read first.